# Where Claude Code keeps its state in a dev container

A dev container is a Docker container that defines one isolated environment for a whole team. When it is rebuilt, its home directory is discarded by default. Claude Code stores its state in that home directory, so with no extra configuration each engineer has to sign in again after every rebuild.

The state lives in two places:

| Location | Contents |
|---|---|
| `~/.claude` (directory) | Authentication token, user settings, session history |
| `~/.claude.json` (file, outside that directory) | Account details, personal MCP servers, per-project trust |

Preserving both takes two settings. A named volume mounted at `~/.claude` keeps the directory, and the `CLAUDE_CONFIG_DIR` environment variable, set to the same path, makes Claude Code write `.claude.json` inside the volume. For a container whose `remoteUser` is `node`, `devcontainer.json` contains:

```json
"mounts": [
  "source=claude-code-config,target=/home/node/.claude,type=volume"
],
"containerEnv": {
  "CLAUDE_CONFIG_DIR": "/home/node/.claude"
}
```

With a different `remoteUser`, swap `/home/node` for that user's home directory. When the file already has a `containerEnv` object, `CLAUDE_CONFIG_DIR` joins it; do not add a second one.

A fixed source name like `claude-code-config` means one volume is shared across all repositories. Including the `${devcontainerId}` variable in the name isolates state per project. The reference configuration in the `anthropics/claude-code` repository does this with `source=claude-code-config-${devcontainerId}`.

GitHub Codespaces needs the same setup. Stopping and starting a codespace leaves `~/.claude` intact, but rebuilding the container clears it.